`yieldbook_bond_reference` supplies the descriptive data in step 3 of `/review-fi-portfolio`, a command in the LSEG Financial Analytics Plugin from Anthropic's anthropics/financial-services repository. The command tells Claude to call it for each bond and extract seven items: security type, sector, ratings, coupon type, call features, issuer and country. Claude is then to build composition breakdowns of the portfolio along four lines, which are sector, rating, maturity bucket and currency.